**I'd like a tiny script where I give it a PR number and Claude Code checks the diff for security holes. How would that look, and where does the review text end up?**

Pipe the diff into a non-interactive Claude Code run and add a security-focused instruction. Save this as a shell script, such as `review.sh`:

```bash
gh pr diff "$1" | claude -p \
  --append-system-prompt "You are a security engineer. Review for vulnerabilities." \
  --output-format json
```

Here `"$1"` is the first argument given on the command line. Running `bash review.sh 123` makes the shell substitute `123`, so the script pulls the diff for PR 123. Because of `--output-format json`, Claude Code prints the review as JSON, and the review text is in the `result` field.